# How to delete a Code Artifact with curl (Claude Compliance API)

This procedure uses the Delete Code Artifact endpoint of the Claude Compliance API, `DELETE /v1/compliance/apps/code/artifacts/{artifact_id}`. Confirm the target before starting, because the call permanently removes the Code Artifact and every one of its versions, and there is no undo.

**1. Set the Artifact ID.** The path parameter `artifact_id` is a string in tagged form, starting with `cart_` (for example `cart_abc123`). Put it in a shell variable:

```bash
ARTIFACT_ID=cart_xyz789
```

**2. Make the key available.** The command below reads the compliance API key from the environment variable `ANTHROPIC_COMPLIANCE_API_KEY` and sends it as a Bearer token in the `Authorization` header.

**3. Send the request.**

```bash
curl https://api.anthropic.com/v1/compliance/apps/code/artifacts/$ARTIFACT_ID \
    -X DELETE \
    -H 'anthropic-version: 2026-10-21' \
    -H "Authorization: Bearer $ANTHROPIC_COMPLIANCE_API_KEY"
```

The endpoint takes the string header `anthropic-version`, here set to `2026-10-21`. It also accepts a string header `x-api-key`, which is optional and which this command leaves out.

**4. Read the response.** With the ID above, a 200 response has this body:

```json
{
  "code_artifact_id": "cart_xyz789",
  "id": "cart_xyz789",
  "type": "code_artifact_deleted"
}
```

Check that `code_artifact_id` matches the value of `ARTIFACT_ID` and that `type` is `code_artifact_deleted`. The `id` field repeats the same value but is deprecated. Keep in mind that the 200 marks the start of the deletion, since the content is removed asynchronously.